What should a developer look for on opening the main loop of a slow wedding-seating planner? The agent calls the Claude API, runs tools, calls again, and eventually shows a chart.

Four questions guide a latency reading of an agent loop. How many model calls does one task make? What happens in the gaps between calls, such as slow tools running one after another? What does the model write, counting its thinking as output along with the visible text? And what does the user see while waiting?

Each answer leads to different levers. Many calls suggest prefetching what the application already knows or moving steps to code. Slow gaps suggest running independent read-only tool calls concurrently, though not tools with side effects or an order. Output that is mostly thinking suggests lower effort. A blank screen with someone watching suggests streaming. This reading costs nothing in API charges.